Nadia looks after audiovisual equipment at a publishing house and is building an inventory dashboard. She wants it to show which meeting hardware is tied to each employee's Zoom account and which meeting templates they have, and she asks whether it could edit them too.

The Zoom Users API lists only read operations here, according to the reference in the Zoom plugin from Anthropic's knowledge-work-plugins repository:

```
GET /users/{userId}/collaboration_devices
GET /users/{userId}/collaboration_devices/{collaborationDeviceId}
GET /users/{userId}/meeting_summary_templates
GET /users/{userId}/meeting_templates/{meetingTemplateId}
```

The first lists a user's collaboration devices, and the second gets the detail of one device. The third gets meeting summary templates, while the fourth gets the detail of one meeting template and needs that template's ID. Since GET is the only method listed on these four paths, Nadia's dashboard can display this information through them but not change it.